`#transports-wg` is the channel on the MCP Discord where the Model Context Protocol (MCP) Transports Working Group discusses topics asynchronously. The server is reachable at `https://discord.gg/modelcontextprotocol`. The channel exists alongside the group's regular weekly meeting and serves the group's work on MCP transport bindings and transport-adjacent protocol architecture.